**Remote Control and background sessions when a claude.ai login expires**

Remote Control sessions and background sessions in agent view both depend on valid credentials in Claude Code. If the user's claude.ai login expires, a Remote Control session can stop working until the user signs in again. A background session in agent view stops making progress unless another credential is available for it to use. Anyone who runs Claude Code sessions unattended should therefore renew the login early by running `/login`.